Removing one key from the key-value data on a Claude Platform user profile takes an empty string: send the key with `""` as its value in an update, and the key is deleted. Sending it with a non-empty value overwrites what was stored. Keys absent from the request are preserved, so there is no need to resend them. This per-key merge is how `POST /v1/user_profiles/{id}` treats the `metadata` field.